A Mac administrator at a publishing house has already pushed managed settings for Claude Desktop, including a proxy and several policies on tools. With editors now installing Claude Duet for Mac, he wants to know how much of that work the new app picks up.

It picks up only part. Computer use (Claude seeing, clicking, and typing in allowed apps, in beta and off by default) and folders (Claude searching and reading files in added folders) follow three kinds of limits in Claude Desktop's configuration profile: computer use limits, folder limits, and organization limits. They don't follow that profile's tool policies. Claude Duet also doesn't read Claude Desktop's other keys, such as its proxy settings, so the proxy entry has no effect on it.

To apply other settings, he deploys a second profile for the preference domain `com.anthropic.aibo.macOS`, with the same key names.